**How can an administrator turn on the combined Chat and Cowork experience in a third-party Claude Desktop deployment?**

Claude Desktop v2.31226.0 (2026-10-08) added the `desktopHome` configuration key for third-party deployments. It controls Unified Claude (beta), which combines Chat and Cowork into one experience with Cowork's agentic capabilities.

Setting the key to `standard` turned Unified Claude on. Setting it to `off` turned Chat and Cowork off entirely, and Code was not affected. Leaving the key out kept the existing Chat and Cowork split until November 10, when Unified Claude was to go on for all orgs.

Spelling mattered. A value that the app did not recognize, such as `Standard` with a capital S, read as `off`, so that typo turned Chat and Cowork off.